Serval automates access and the employee lifecycle, according to its listing on Claude Marketplace. The Claude-powered service management platform runs three processes for this purpose: just-in-time access, onboarding, and offboarding. The listing characterizes the workflows that carry them out with two words, calling them deterministic and auditable. That description is Serval's own, as the provider of the product.